A pet supply retailer builds every Claude call from one settings object. It works for the live shopping assistant, but the same settings draw validation errors when the developer submits catalog rewrites for background processing.

The background path is the Message Batches API, which processes many Messages API requests asynchronously. It accepts almost any Messages request, but these settings return a validation error:

- `stream: true`
- `speed` (Fast mode)
- `fallbacks` (server-side fallback)
- the async-tool features, meaning `status` on a `tool_result` block and the `wait_20261101` tool
- `server_timeout_minutes` (server timeout, in beta)

`max_tokens: 0` is refused as well, since each batched request needs `max_tokens` of at least `1`. The developer keeps a second settings object for batches with all of these removed and a positive `max_tokens`.